**Did the article go live or not?**

A newsletter editor clicks a button labeled "Publish," and a small pop-up message says her post was submitted. She now wonders whether it is live or waiting for someone's review.

The frontend-design skill in Anthropic's claude-plugins-official repository instructs Claude to keep an action's name the same through the whole flow. Its example fits the editor exactly: the button that says "Publish" produces a toast, a brief confirmation message, that says "Published."

The skill gives its reason. The vocabulary of an interface is the signposting for someone navigating the product, and cohesion and consistency are how people learn their way around. When the button and the confirmation share a word, the editor can connect her click to its outcome without guessing.